**Q: Claude keeps giving me a capacity error, yet status.claude.com shows nothing wrong. Is the status page just slow to update?**

The page isn't lagging in this case. Capacity issues don't appear on Claude's status page at all, because they are normal load management and not technical problems. They arise when Claude's infrastructure faces high demand system-wide, and they produce the message "Due to unexpected capacity constraints, Claude is unable to respond to your message. Please try again soon." The status page covers confirmed service incidents, which are actual technical problems. For a capacity message, wait a few minutes and try again.